**Header values and header names in the `anthropic` Python SDK 1.x**

`bytes` header values raise in the `anthropic` Python SDK 1.x, so call `.decode()` on them before passing them. Header names are also merged case-insensitively across `default_headers`, `extra_headers`, `with_options(default_headers=...)` and `ANTHROPIC_CUSTOM_HEADERS`: a later entry replaces an earlier one of the same name whatever its casing. Code that relied on two casings producing two header lines should send one comma-joined value.

```python
raw_value = b"abc"
extra_headers = {
    "x-example": raw_value.decode(),
    "x-tags": "one,two",
}
```